`VITE_COPILOT_RUNTIME_URL` is the web build variable used for a split deployment of the CopilotKit finance assistant quickstart. It defaults to `/api/copilotkit`; in a split setup it points at the server's `/api/copilotkit`. The built frontend, `web/dist`, is deployed as a static site on Vercel, Netlify or Cloudflare Pages. The server runs on any Node host with `ALLOWED_ORIGINS`, its list of CORS origins, set to the frontend's origin. Cloudflare Workers does not run the quickstart's Express server.